**Q: I'm building on the Claude API from my laptop, and the same code will later run in our CI pipeline. Should both authenticate the same way?**

The recommendations differ by environment. On your laptop, where you are doing local development, sign in with Anthropic's `ant` command-line tool:

```bash
ant auth login
```

That command opens your browser, and afterward the SDK and CLI use the credentials automatically unless `ANTHROPIC_API_KEY` is set.

For code that runs in CI, or on a server with an identity provider, set up Workload Identity Federation instead of the CLI sign-in. In your case that means `ant auth login` for the laptop and Workload Identity Federation for the pipeline.